One encryption setting shuts off Claude's codebase vulnerability scanning for a whole organization. An Enterprise organization that relies on the Claude Security beta should know this before changing how its keys are managed, since the two features don't work together. The setting is customer-managed encryption keys, abbreviated CMEK, and enabling it turns Claude Security off.